**We have services in several languages that all need full lists from Anthropic's org-management API. Is there one pagination call that works everywhere?**

No single name carries across SDKs. The Admin API, Anthropic's API for managing members, invites, workspaces and keys, splits lists into pages, and each SDK walks through all of them in its own idiom:

- Python: loop over the iterator that `list` returns.
- TypeScript: use `for await`.
- C#: use `await foreach` over `page.Paginate()`.
- Go: call `ListAutoPaging`, then `.Next()` and `.Current()`.
- Java: call `.autoPager()`.
- PHP: call `->pagingEachItem()`, available from 0.55.0.
- Ruby: call `.auto_paging_each`.
- Rust: call `.auto_pager()`.

All of these fetch later pages automatically. The Admin API is in every SDK release from August 26, 2026 on, under the beta organization accessor (`client.beta.organization` in Python spelling).